**Decision guide: can this project use the Claude Managed Agents event stream?**

Claude Managed Agents sessions are controlled through events. Your application watches a session over a stream, directs it by sending events, and responds when it pauses for input. Four checks tell you whether the session event stream fits a project.

**Is beta acceptable?** The feature is in beta, and its beta header is `managed-agents-2026-04-01`.

**Which platform do you run on?** It is offered, in beta in each case, on the Claude API, Amazon Bedrock, Claude Platform on AWS, and Claude Models on Google Cloud (Anthropic managed).

**Which model do you need?** The supported models are:

- Fable: `claude-fable-5-2`, `claude-fable-5-1`, `claude-fable-5`
- Mythos: `claude-mythos-5-2`, `claude-mythos-5-1`, `claude-mythos-5`, `claude-mythos-preview`
- Opus: `claude-opus-5-6`, `claude-opus-5-5`, `claude-opus-5`, `claude-opus-4-8`, `claude-opus-4-7`, `claude-opus-4-6`, `claude-opus-4-5-20251101`
- Sonnet: `claude-sonnet-5-6`, `claude-sonnet-5-5`, `claude-sonnet-5`, `claude-sonnet-4-6`
- Haiku: `claude-haiku-5-5`, `claude-haiku-4-5-20251001`

Two of these identifiers carry a date suffix: `claude-opus-4-5-20251101` and `claude-haiku-4-5-20251001`.

**How is data retained?** Claude Managed Agents is not eligible for zero data retention (ZDR). The one exception is self-hosted Managed Agents under Legacy ZDR. A session is a stateful resource, and its transcript persists until you delete it.